A fund accountant writing instructions for Claude on month-end reconciliations begins with three paragraphs explaining what a reconciliation is. She is unsure whether to keep them.

The skill-creator skill in Anthropic's financial-services repository, a guide to writing skills (packages that extend Claude with knowledge, workflows and tools), gives her a starting point: "Default assumption: Claude is already very smart." It tells authors to add only context Claude doesn't already have and to challenge each piece of information with two questions: "Does Claude really need this explanation?" and "Does this paragraph justify its token cost?"

Applied to her draft, the general definition of reconciliation is a candidate for removal, while her firm's particular account mappings are likely to pass both tests. Where she does need to show how something is done, the guide prefers concise examples over verbose explanations, so one short worked entry beats a page of description.